`/background` (alias `/bg`) moves the current Claude Code conversation into a background session, which keeps running without a terminal and appears in agent view (`claude agents`, in research preview). Several kinds of in-flight work travel with it and keep running: background shell commands that are still executing, backgrounded subagents, and scheduled tasks created with `/loop`. An MCP task on a remote server can carry over as well. A subagent is handled as a unit with everything it started, so it makes the move only if all of that work can move too.